**Q: Configure showed up this morning, but there's still nothing about encryption keys. How long do I wait, and is a key even mandatory?**

A customer-managed key is optional with Enterprise Frontier Safeguards (EFS) on Claude Platform. If you do want one, whether yours or a customer's, access to keys can arrive a day later than EFS access itself.

To check, open the Claude Console's Data retention page (platform.claude.com/data-controls/retention), select **Organization**, and look for **Encryption keys**. Until it appears, hold off on two actions: registering the key and creating the workspace. If a day passes and **Encryption keys** is still missing, ask your Anthropic account team or contact support.